**Discriminating cases**

Discriminating cases are the eval cases that vary most from rep to rep in the baseline run of an eval hill-climb on a Claude-powered app. Trimming to them lowers the cost of the loop. Cases are ranked by cross-rep variance, and the top K are kept for the rounds. The saving comes with a closing step: the full set is run on both the baseline and the winning version at the end, to confirm the result.